`main.py`, `mcp_client.py` and `mcp_server.py` are among the main files of the MCP chatbot project in Claude Academy's course "Building with the Claude API". They appear in the project directory after the starter download, `cli_project.zip`, has been extracted. The project is a Python command-line chatbot with two components, a Model Context Protocol (MCP) client and a custom MCP server. Of these three files, `main.py` is the one that is run to start the application.

```bash
uv run main.py
```